**Two new warnings for a gateway with an empty address list**

Tomasz set up a gateway for his small team's Claude Code use over a weekend and never filled in the list of network address ranges. After an upgrade, he saw a warning as the gateway started, and later a second one that appeared only once.

Both came from Claude Code 2.1.268, released September 10, 2026. That version added a startup warning for gateways when `access_control.allow_cidrs` is empty; CIDR is the notation for writing a range of IP addresses. The same version added a one-time warning the first time a request arrives from a public address.

The first message tells Tomasz that `access_control.allow_cidrs` has no entries. The second tells him that a request reached the gateway from a public address. Because that second warning is one-time, later public requests do not raise it again.